**Claude Code uses Haiku for the little background jobs like naming sessions, right? I figured that carried over when I moved to Microsoft Foundry.**

Not by default. Background tasks such as session title generation run on what Claude Code calls the small/fast model, and that is normally a Haiku-class model. On Microsoft Foundry, though, Claude Code defaults the small/fast model to your primary model. The reason is that some accounts have no Haiku deployment.

To have Haiku handle background tasks, set `ANTHROPIC_DEFAULT_HAIKU_MODEL` to a Haiku deployment that is available in your account. With a deployment named `claude-haiku-4-5`:

```bash
export ANTHROPIC_DEFAULT_HAIKU_MODEL='claude-haiku-4-5'
```

In PowerShell, use `$env:ANTHROPIC_DEFAULT_HAIKU_MODEL = "claude-haiku-4-5"`.